Tool interaction tests answer one question for a Claude API integration: does Claude use the application's tools correctly across various scenarios? The developer supplies a range of situations and examines what Claude does in each. For a `get_weather` tool, the range could include a request that names a city, a request that asks for `celsius`, a request with no location and a message that has nothing to do with weather. Each case is checked for whether the call was appropriate and whether its inputs were right.